# Design note: shipping an agent that depends on several plugins (Claude Agent SDK)

**Context.** Our agent, built on the Claude Agent SDK, uses two plugins, which are local directories that add skills, agents, hooks or MCP servers to Claude Code. One belongs to the project. The other is shared across projects and lives in each user's home directory.

**Decision: keep them separate.** Merging them is unnecessary, because a single session can draw plugins from different locations. In both the TypeScript and Python SDKs, the `plugins` option takes multiple entries, and each one carries the type `"local"` and its own `path`.

**Conventions for plugin authors.**

- Each skill gets a dedicated subdirectory under `skills/` with a `SKILL.md` inside it, as in `skills/my-skill/SKILL.md`. We verify this layout whenever a plugin's skills fail to appear.
- The `.claude-plugin/plugin.json` manifest is optional, and components are auto-discovered without it. Authors who include one must keep it syntactically valid JSON, and we check it whenever a plugin won't load.

**Conventions for deployment.** With two locations, two directories have to be in place on every machine. For each one, we confirm that the directory exists and that its file permissions leave it readable. These are the same checks we repeat if a plugin fails to load later.

**Startup verification.** The agent inspects the init message, the system message with subtype `init`. Its `plugins` list should contain both plugins. Its `skills` list should contain every plugin skill we rely on, each shown with the correct namespace, which is the name of the plugin that supplies it. TypeScript exposes these lists as `message.plugins` and `message.skills`, while Python code reads them with `message.data.get('plugins')` and `message.data.get('skills')`.